**A quick look at who is at an account in Common Room**

For a fast "who's there" on a company, or for spotting people who may have departed, a short unscored list of names and titles is enough. That same list is unsuitable as a ranking of contacts, since it stops at 5 entries, carries no scores and may include former employees. The Common Room plugin's `account-research` skill describes the Organization property `topContacts` in these terms and limits Claude's use of it accordingly.